**Reading a supporting file that has no local copy**

A skill's instructions may point to files such as `scripts/extract.py`. For a filesystem skill the model opens them with the host's file-read tool, but a skill served over the Model Context Protocol (MCP) has nothing on disk. The illustrative host design in SEP-2640, the MCP Skills Extension created 2026-04-23, fills the gap with a tool that can read any MCP resource, skill-related or not, given a server name and a URI. It is called `read_resource`:

```json
{
  "name": "read_resource",
  "description": "Read an MCP resource from a connected server.",
  "inputSchema": {
    "type": "object",
    "properties": {
      "server": {
        "type": "string",
        "description": "Name of the connected MCP server"
      },
      "uri": { "type": "string", "description": "The resource URI" }
    },
    "required": ["server", "uri"]
  }
}
```